Having learned that her Admin API key cannot manage token issuers in the Claude API, a freelance DevOps consultant asks where the right credential comes from. The Federation Issuers endpoints, at `/v1/organizations/federation_issuers`, need an OAuth access token with the `org:admin` scope, and there are two ways to get one.

The first is a login command:

```
ant auth login --scope org:admin
```

The `--scope org:admin` flag requests the scope that these endpoints demand. The second is a workload identity federation (WIF) rule, which can also be the origin of an `org:admin`-scoped token. A token from either route satisfies the requirement for all five operations: create, list, get, update and archive. Anthropic's guide "Manage WIF with the Admin API" is the related reading. Whichever route she picks, an Admin API key remains unaccepted on these calls.